**Q: I'm browsing Anthropic's official Claude plugins and noticed a skill about hookify rules. When does it come into play?**

That is `writing-hookify-rules`, version 0.1.0, which ships with the hookify plugin in Anthropic's claude-plugins-official repository on GitHub. Hookify creates hooks from small markdown files that pair a pattern to watch for with a message to show, and this skill explains how to write those files.

According to its description, the skill should be used when a user asks to "create a hookify rule", "write a hook rule", "configure hookify" or "add a hookify rule". The description also covers any case where the user needs guidance on hookify rule syntax and patterns.